Developers who wanted OpenTelemetry traces from Anthropic's C# Foundry client got native support on 2026-10-14. Tracing was built into the client as a feature of that day's release, and the SDK produced its own spans for a tracer provider to pick up. The version to look for is 0.8.0 of `Anthropic.Foundry`, the Foundry package that belongs to the Anthropic C# SDK.